**Do I have to choose between compaction and the memory tool?**

*I'm designing an agent that will run for hours on the Claude API and assumed these were competing solutions to the same problem.*

They solve different halves of it, and for a long-running agent you should consider using both. Compaction is server-side summarization that starts when the conversation approaches the context window limit. Its contribution is a small active context with no bookkeeping in your client. The memory tool lets Claude write files under `/memories`, which your application stores. Those files hold the information that has to survive summarization. A decision made in the first hour, once recorded in memory, can be read back after the messages that produced it have been summarized.